While reviewing a nightly job at an online bookstore, an engineer spots a circular question: if the job checks Anthropic's signatures on the Access Transparency log, and the same API says which signing key to use, what has been proven?

`axt-verify`, Anthropic's open-source verifier for the Access Transparency transparency log (beta), avoids the circle. Each release has one or more log signing keys built in, taken from Anthropic's published key fingerprints. The binary therefore never asks the Compliance API which key to trust when it checks a checkpoint, the signed statement that commits to every log entry so far.

Built-in keys create one maintenance task. When Anthropic rotates a key, the bookstore upgrades on the switch date to the `axt-verify` release that carries the new key. The Go install command, which needs Go 1.27 or newer, gets the newest release:

```bash
go install github.com/anthropics/axt-verify/cmd/axt-verify@latest
```